`GetAccountExternalStorage`, `ListAccountExternalStorages`, `UpdateAccountExternalStorage` and `DeregisterAccountExternalStorage` act on storage destinations that are already connected for Enterprise Frontier Safeguards (beta) on Claude Platform on AWS. In that order, they view one destination, list your destinations, change a destination's display name, and delete a destination. The delete action removes only the destination, so the S3 bucket remains. All four are `aws-external-anthropic` IAM actions that a custom policy allows on `Resource: "*"`.